**`fallbacks` and the advisor's `model`: one shared requirement**

`fallbacks` lists models for server-side fallback, and the advisor tool's `model` names the model that advises. On the Claude Messages API, both fall under the same rule when a request has the wait tool, a running result (`status: "running"`) or a late result (one sent later for an async call). Every model named in those places has to support async tools, and the API answers with a 400 error if one doesn't. Client-side fallback has the same need: the model that your application switches to must support async tools too.